**Enabling async tools from C#: which call, which property?** Using Claude Managed Agents. I went through my `Agents.Create` code looking for it.

Look at session creation instead. Async tools are turned on for a Managed Agents session by passing the `AsyncTools` property to `client.Beta.Sessions.Create`, with a `BetaManagedAgentsSessionAsyncToolsEnabledParams` object as its value. It sits beside the agent and environment IDs:

```csharp
using Anthropic.Models.Beta.Sessions;

var session = await client.Beta.Sessions.Create(new()
{
    Agent = agent.ID,
    EnvironmentID = environment.ID,
    AsyncTools = new BetaManagedAgentsSessionAsyncToolsEnabledParams(),
});
```

Here `agent` and `environment` are the objects you created beforehand. The method belongs to the beta surface of the C# SDK, and it attaches its beta header without extra code.